**`tool_result`-only replies: the rule for pending server tools**

A `tool_result`-only user message is what the Claude API expects when one assistant turn called client tools, which your code runs, and also called a server tool whose result block hasn't appeared yet. In that situation, adding a `text` block after the results ends the turn early. If the server tool was one Claude called directly, the consequence is a 400 error, and the error names the server tool left unresolved. Trailing text is fine in turns that involved client tools alone.